**Q: I'm building a chat UI on the Claude Agent SDK for TypeScript and want a "contacting the model" indicator. Is there a signal right before each API call goes out?**

There is, provided you enable `includePartialMessages`. Version 0.2.108 of the Claude Agent SDK for TypeScript added `'requesting'` to the `SDKStatus` type. When `includePartialMessages` is enabled, the stream emits this system status message before each API request:

```ts
{type:'system', subtype:'status', status:'requesting'}
```

Match on those three fields and show your indicator when the message arrives. Because it precedes each API request, expect to see it again whenever another request is made. If it never appears, check that `includePartialMessages` is turned on and that you run 0.2.108 or later.